Puns and idioms come out flat in a streaming service's Claude-based subtitle adapter, and the team's first idea is to bolt a bigger model on beside the current one.

On Claude Platform the recommended order is to tune one model before adding a second. First, sweep effort on the current model: run the same subtitle samples at each effort level and record score and spend. Most workloads end at this step. If the sweep still shows a quality gap, the second step is to price the stronger model running alone at low effort.

Only then is a pairing worth considering, either an advisor (a smaller model escalates to a frontier model on demand) or an orchestrator (a frontier model delegates the bulk work). The team should build one only if it beats the single model's whole curve of score against spend, not just one point on it.